**Do I hardcode my custom model's pricing in the eval runner so the hill-climb report can show cost?**

No, the runner doesn't compute cost. Supply the rates in `_state.json`, the loop state and report config for hill-climbing a Claude-powered app. Its `prices` map takes a model name with an input rate (`in`) and an output rate (`out`). The neighboring `perf_fields` list gives performance fields a label and a unit:

```json
{ "perf_fields": [
    {"id": "cost_usd",  "label": "Cost",    "unit": "$"},
    {"id": "latency_s", "label": "Latency", "unit": "s"}
  ],
  "prices": {"my-custom-model": {"in": 2.0, "out": 8.0}} }
```

Both keys are optional. The `cost_usd` value itself is derived from the `model` and `usage` on each `results.jsonl` row.